Your Anthropic account team is the contact for the last of the "This is a beta tunnel" leak steps for a research preview MCP tunnel in claude.ai. Notify the team once an Owner has archived the tunnel. One condition adds a request: if the tunnel's page showed no banner, also ask for access to MCP tunnels. You need that access to set up a new tunnel.